Keeping the environment key out of the sandbox is one of the changes made when the Claude Managed Agents self-hosted sandboxes examples moved from claude-cookbooks to claude-quickstarts. It applies to the Daytona, Modal and Vercel examples. On these providers a work item gets turned away if it shows up lacking the credential that each sandbox is now given in place of the key, namely a per-session secret.